**Cold-start latency and pricing model for Agent SDK sandboxes**

Cold-start latency and pricing model are two criteria for choosing a sandbox provider for the Claude Agent SDK. Cold-start latency is the time from creating a sandbox to being ready to accept the first request. Ephemeral patterns, which create a container per task, need sub-second starts, while long-running patterns with persistent containers tolerate more. The pricing model may be per-second, per-request, or flat hourly billing. Per-second pricing suits bursty ephemeral workloads, and hourly billing suits long-running sessions.